Mei is tidying up tool connections in Claude Code. Her own entry points at `https://example.com/mcp`, and a plugin's entry looks almost the same. She wants to predict whether she will get one connection or two.

Claude Code matches plugin-provided MCP servers and claude.ai connectors against higher-precedence servers by endpoint. Two URLs are the same endpoint when they differ only in the letter case of the scheme or host, the scheme's default port, or a trailing slash. Compared with Mei's URL:

| Plugin's URL | Result |
| - | - |
| `HTTPS://Example.com/mcp` | Same endpoint |
| `https://example.com:443/mcp` | Same endpoint |
| `https://example.com/mcp/` | Same endpoint |
| `https://example.com/v2/mcp` | Two servers |
| `https://example.com/mcp?team=a` | Two servers |
| `https://mei@example.com/mcp` | Two servers |
| `https://example.com:8443/mcp` | Two servers |

The last four differ in path, query string, userinfo (the part before `@`), and non-default port, and any one of those makes two servers.